Olga runs a Python research helper in her lab. When she realizes she asked Claude for the wrong report, she wants to halt it and ask something else in the same conversation.

The Python Agent SDK handles this with `interrupt()` on the `ClaudeSDKClient`. A `receive_response()` loop reading the response ends at the interrupted response's `ResultMessage`, the message that closes each response. She sends her next message only after that result arrives:

```python
async with ClaudeSDKClient() as client:
    await client.query("Write a long report on soil acidity.")
    await asyncio.sleep(3)
    await client.interrupt()
    async for message in client.receive_response():
        if isinstance(message, ResultMessage):
            print(message.subtype)

    await client.query("In one sentence, what is pH?")
    async for message in client.receive_response():
        if isinstance(message, ResultMessage):
            print(message.subtype)
```

The first loop reports `error_during_execution`, and the second loop reads Claude's answer to the new question.